**Sending approval details from the back end**

To keep a Linked billing (beta) approval's details from passing through the browser, your back end posts them as JSON and receives a `request_uri` in return. An HTTP client does this work, since Anthropic's SDKs have no coverage for `auth.claude.com`; Python code can use `httpx2`, which is installed with the Anthropic Python SDK. Claude Platform calls this step the pushed authorization request, sent to `https://auth.claude.com/v1/oauth/par`. Below, `fields` is a dictionary holding the approval's details.

```python
import httpx2

response = httpx2.post(
    "https://auth.claude.com/v1/oauth/par",
    json=fields,
    timeout=10,
)
print(response.json()["request_uri"])
```